**Q: We'd like a toggle in our app that flips between standard and fast Claude Opus 5.5 on Microsoft Foundry. Can one deployment handle both?**

Not with a standard deployment and a request parameter. In Microsoft Foundry, speed is set by the deployment, so your toggle should choose which deployment receives the request. For fast mode, target a deployment of `claude-opus-5-5-fast` and don't include `speed` in the request.

Sending `"fast"` to a `claude-opus-5-5` deployment fails. A Foundry deployment returns an error for any `speed` value it doesn't support, and it does so even though the underlying model, Claude Opus 5.5, supports fast mode. This differs from the Claude API, where `speed: "fast"` on a Messages API request is the way to opt in. Fast mode offers up to 2.5x higher output tokens per second at premium pricing.